**I set a flat 15-day expiry on the IDs I keep for deduplicating attestation events, matching the re-read window. Good enough?**

No. The cutoff is longer, and it is measured from your last completed daily re-read instead of from the current time.

For Security posture activities in the Compliance API Activity Feed, the daily re-read is the once-a-day run with a 15-day look-back window. Record the start time of each daily re-read that completes. Delete a stored activity `id` only if you stored it more than 16 days before the latest recorded start.

For example, if the latest recorded start is November 20 at 02:00 UTC, only IDs stored before November 4 at 02:00 UTC can go. While daily re-reads keep failing, that start time stays put, and so does the cutoff.